Ade maintains an internal help desk bot for a manufacturer with hundreds of equipment manuals. He wants Claude to answer from the right passages, and he needs to learn how to split the manuals, search them and rank the matches.

The Claude Academy course "Claude with Google Cloud's Vertex AI" has a section for this called "Retrieval Augmented Generation" (RAG). It begins with Introducing Retrieval Augmented Generation, then covers Text chunking strategies, Text embeddings, The full RAG flow and Implementing the RAG flow. Later lessons are BM25 lexical search, A Multi-index RAG pipeline, Reranking results and Contextual retrieval. Ade will find it right after the tool use section, and it finishes with a quiz on Retrieval Augmented Generation.